F1, the daily low-stock sweep, is the eval task in the StockPilot workshop (Code with Claude 2026) that checks whether an inventory agent catches a top-seller stockout in time. According to the workshop's measured results, the original agent needed 488 seconds and 102 tool calls for this task. After decomposition, the agent did the sweep in about 100 seconds using 3 scripts.